Upload time is invisible to a clock started after sending, and a network unlike production's uplink misrepresents it. Both mistakes hide the cost that a message thread eliminates on the Claude API by sending only new messages after the first call. Take time to first token (TTFT) from the second call onward, keep failed continues and retries in the numbers, and list request bytes per call next to it as the much steadier figure.